**Q: I thought anything under `client.beta` sends a beta header automatically. Does the Go SDK still do that for files and skills?**

Not from Go SDK 1.68.0. On August 27, 2026, the SDKs changed `client.beta.files` and `client.beta.skills` so that they stopped sending the `files-api-2025-04-14` and `skills-2025-10-02` beta headers. Since that change they return the same shapes as `client.files` and `client.skills`.

The change shipped in Python SDK 1.2.0, TypeScript SDK 0.122.0, Go SDK 1.68.0, Java SDK 2.59.0, Ruby SDK 1.67.0, and C# SDK 12.44.0. The beta shapes didn't disappear, though. A request that still sends one of those beta headers keeps receiving the beta shapes, so check for headers your own code adds if the old format still shows up.